Family tree software often leans on a handful of archive sites. One developer's genealogy assistant has a main agent whose `web_fetch` tool has `allowed_domains` set to `example.com`. She wants a census helper to skip the site's forum, and a newspaper helper to also read `example.net`.

Only the first wish can be met from the helper's side. On Claude Managed Agents (beta, header `managed-agents-2026-04-01`), an agent listed in the `predefined_agents` list of `subagents` can narrow a web tool's reach but never widen it.

The census helper sets `blocked_domains` to `forum.example.com`. It keeps the session agent's `allowed_domains` and loses that host within it. The newspaper helper, with its own `allowed_domains` of `example.com` and `example.net`, reaches only hosts that both its list and the session agent's list cover, which excludes `example.net`. To open that site, she adds it to the session agent's list too.